**Worked example: preparing a long multi-agent job on Claude Code 2.1.296**

Suppose a developer runs a long job in Claude Code with Sonnet 5.5, using a workflow alongside a separate custom subagent. Version 2.1.296 added controls for several parts of such a job.

*One model for the workflow.* The developer sets `CLAUDE_CODE_WORKFLOW_SUBAGENT_MODEL`. Every workflow agent then runs on that single model, and the custom subagent, which is outside the workflow, keeps its own.

*Earlier compaction.* The developer wants the custom subagent to compact its conversation sooner than the main one does. Adding `autoCompactWindow` to the subagent's frontmatter allows it to auto-compact earlier than the main conversation's window. The key is also accepted in `--agents` definitions.

*Overload retries.* An overloaded request returns status 529, and Claude Code retries with a backoff delay. The environment variable `CLAUDE_CODE_OVERLOADED_RETRY_MAX_DELAY_MS` sets a longer maximum for that delay.

*A large file.* One text file exceeds the Read tool's usual size limits. With the `allow_large` option, Claude can read it in one call, provided it needs the whole file and the context has room.

*Cost reporting.* Assume the job makes 5 million tokens of Sonnet 5.5 cache reads. Version 2.1.296 prices these at $0.10 per million tokens, where the earlier figure was $0.20:

| Rate per million tokens | Cost of 5 million tokens |
|---|---|
| $0.20 (before) | $1.00 |
| $0.10 (2.1.296) | $0.50 |

The new rate is used by `/cost`, the status line, `--max-budget-usd` and the SDK's cost figures.